WSL, short for Windows Subsystem for Linux, lets a Windows user install `ant`, the Claude Platform CLI, with the same curl command used on macOS and Linux. Run it inside WSL:

```bash
curl -fsSL https://platform.claude.com/install/ant.sh | sh
```

One condition follows. If you then sign in with `ant` inside WSL, your code has to run in WSL too in order to find that sign-in.